Update Session, the beta Managed Agents endpoint of the Claude API, can rename a session with a single curl command against `api.anthropic.com`. The session ID goes in the URL, the API key goes in a bearer `Authorization` header, and the new name goes in the `title` field of the JSON body:

```bash
curl https://api.anthropic.com/v1/sessions/$SESSION_ID \
    -H 'Content-Type: application/json' \
    -H 'anthropic-version: 2026-10-21' \
    -H 'anthropic-beta: managed-agents-2026-04-01' \
    -H "Authorization: Bearer $ANTHROPIC_API_KEY" \
    -d '{"title": "Order #1234 inquiry"}'
```